**Q: Our team runs Claude Code on Bedrock. I assumed auto mode there uses the platform's server-side classifier out of the box. Was that the case in 2.1.273?**

No. Claude Code 2.1.273 changed auto mode on Bedrock, Vertex and Foundry to use the local classifier by default. The changelog qualified that default with the words "for now", so it was described as the arrangement at the time of that release rather than a permanent one.

To use the platform's server-side classifier instead of the local one, set:

```bash
CLAUDE_CODE_AUTO_MODE_SERVER=1
```

The same default and the same variable were given for all three platforms: Amazon Bedrock, Vertex and Microsoft Foundry.